**Comparison: how long a browser driver lives in Python and in TypeScript**

A driver operates the browser for the beta browser toolset in Anthropic's Python and TypeScript SDKs. Its lifetime is set by your code, because the tool runner, the helper that runs the agentic loop, never closes the toolset. The two languages mark that lifetime differently. In both listings, `client` is an `Anthropic` client and `ExampleBrowser` is a made-up name for a real provider's driver class.

Python opens the driver as a context manager. Creating the runner and iterating over it both happen inside the `with` block:

```python
with ExampleBrowser() as browser:
    runner = client.beta.messages.tool_runner(
        model="claude-opus-5-6",
        max_tokens=1024,
        tools=[browser],
        messages=[{"role": "user", "content": "What heading does example.com show?"}],
    )
    for message in runner:
        print(message)
```

TypeScript constructs the driver with `new`, does the work in `try`, and closes it in `finally`:

```typescript
const browser = new ExampleBrowser();
try {
  const runner = client.beta.messages.toolRunner({
    model: "claude-opus-5-6",
    max_tokens: 1024,
    tools: [browser],
    messages: [{ role: "user", content: "What heading does example.com show?" }]
  });
  for await (const message of runner) {
    console.log(message);
  }
} finally {
  await browser.close();
}
```

The end of the message loop is not the end of the driver in either listing. After the last message, the toolset is still open, so a second runner can receive the same `browser` instance in its `tools`. Put that second run inside the same `with` block in Python, or inside the same `try` block in TypeScript, ahead of `await browser.close()`.